Forty seconds into a demo, a consultant's notebook cell is still running with no result, and he reaches for the stop button, convinced that the request has hung. He had asked Claude for a full valuation workbook.

A wait of that length is expected. The Claude Cookbook notebook "Building custom Skills for Claude" (October 15, 2025), whose default model is `claude-sonnet-5-5`, notes that generating a complex financial model with skills may take 1-2 minutes. Its example is a discounted cash flow (DCF) Excel model, produced by combining the Financial Modeling Suite custom skill with Anthropic's pre-built `xlsx` skill in a `client.beta.messages.create(...)` call. The notebook's Python cell prints a warning before it sends the request:

```python
print("\n⏱️ Note: Complex financial model generation may take 1-2 minutes.\n")
```

The consultant should let the cell finish, and he can print a similar notice so that his audience knows what to expect.